The server tool result breakpoint, which the Claude API adds automatically, exists to avoid repeated work inside a single request. Each use of a server tool such as web search, web fetch or code execution lengthens the prefix that later iterations of the agentic loop depend on. With the breakpoint in place, those iterations read the growing prefix from the prompt cache and skip reprocessing it. The API adds this breakpoint only when the request already includes at least one `cache_control` marker, so a request without prompt caching doesn't get it.